A team lead is writing onboarding notes for new hires who will use a plugin that loads coding rules and review comments into their agent. She wants the notes to say what each person must set up before the commands will work.

For the Qodo plugin for Claude Code, the requirement is a Qodo API key, the credential the plugin needs for its connection to Qodo's AI-powered code quality platform. A key can be obtained at app.qodo.ai, and it has to be configured in this file:

```
~/.qodo/config.json
```

Her notes come to three steps: get a key at app.qodo.ai, configure it in ~/.qodo/config.json, and then use the plugin's two commands. /qodo-get-rules loads relevant coding standards, and /qodo-pr-resolver pulls in Qodo's review comments on the current branch's pull request.